A sales director is puzzled. His best rep's recent closing call seems like the truest picture of the company's voice, yet he suspects an official guide would outrank it by a wide margin.

The source-ranking reference for the discover-brand skill, in Tribe AI's Brand Voice plugin for Claude Cowork, shows that gap with two made-up examples under default weights. A brand guidelines document updated 3 months ago, categorized AUTHORITATIVE with trust weight 1.0, gets recency 1.0, explicitness 1.0, authority 1.0, specificity 0.7 and consistency 0.7, for a score of 0.925. A Gong sales-call transcript from 2 months ago, categorized CONVERSATIONAL with trust weight 0.6, gets 1.0, 0.2, 0.4, 0.7 and 0.4 on the same factors:

```
(1.0×0.30 + 0.2×0.25 + 0.4×0.20 + 0.7×0.15 + 0.4×0.10) × 0.6 = 0.345
```

The call is equally recent and specific, but its patterns are implicit and its category weight is lower.